**Spelling `include_inherited` and `enabled` across SDKs**

`include_inherited`, set to `true` on List Slack Workspaces in the beta Claude Tag API (Claude Enterprise organizations only), is used to check what a Slack channel would inherit after removal. Java and PHP spell it `includeInherited`, while C# and Go spell it `IncludeInherited`. Find the channel's workspace and read its `enabled` setting (`Enabled` in C# and Go). If it is `true`, removal would turn Claude back on, so keep the channel when Claude must stay off. The check isn't enough for a channel shared across an Enterprise Grid.